"Map your understanding and build lessons from the gaps" is a Claude Academy use case, listed as a 20-minute personal task done in Claude. It shows Claude Opus 5.5 tracing a person's confusion about a concept back to where it begins. The model maps what the person already understands, finds the specific misconception underneath the confusion, and builds personalized learning experiences around that misconception. The worked example follows someone who keeps running into Bayesian reasoning and cannot follow the logic once it gets specific.